**Confirming that a Claude Code binary matches its release**

To confirm a Claude Code binary is the published one, compute its SHA256 hash. With the file in the current directory, macOS uses `shasum -a 256 claude`, Linux uses `sha256sum claude`, and Windows PowerShell uses `(Get-FileHash claude.exe -Algorithm SHA256).Hash.ToLower()`. A binary already placed by the native installer is hashed at `~/.local/share/claude/versions/VERSION`, with the release number substituted for VERSION. The expected value comes from that release's signature-verified `manifest.json`, under `platforms.<platform>.checksum`.